Weighing token price against knowledge recency separates two models in the current Claude lineup. Prices from $0.10 for input and $0.50 for output per million tokens, paired with a June 2026 reliable knowledge cutoff, describe Claude Haiku 5.5. A later cutoff of October 2026 at $2 and $10 describes Claude Sonnet 5.6. Both use adaptive thinking, marked always on for Claude Sonnet 5.6 but not for Claude Haiku 5.5. Each provides 1M tokens of context and 128K tokens of max output, with Claude API effort defaulting to `medium`.